**Naming the tools that may supply URLs to web_fetch**

From 1 to 128 distinctly named tools can be listed as the ones whose results contribute fetchable URLs to a Managed Agents agent's web_fetch tool. Allowing no tool's results is not done with a list of zero entries, which is rejected; "none" serves that purpose. In the public beta Anthropic Terraform provider, the `anthropic_beta_agent` data source exposes the list as `only.tools`, present in `client_tool_results` and in `server_tool_results` within web_fetch's `url_sources`.

```
tools.agent_toolset_20260401.configs.web_fetch.url_sources.client_tool_results.only.tools
tools.agent_toolset_20260401.configs.web_fetch.url_sources.server_tool_results.only.tools
```